Typing a request such as "Every Monday at 9 AM, summarize last week's messages in my team's Slack channels" into any conversation is enough to begin setting up recurring work. Claude may follow with questions about the timing or the job, then proposes a name, a schedule, and instructions, which you review before clicking "Schedule." This conversational route to a scheduled task belongs to the new Claude experience, the merged chat and Cowork version whose message box has no "Chat" and "Cowork" options.